Claude Fable 5 was trained on data up until January 2026, which makes that month its knowledge cutoff, the date to which its training data extends. Fable 5 may not be aware of events or information from after January 2026. Its cutoff is five months earlier than the June 2026 cutoff shared by Claude Fable 5.1 and Claude Fable 5.2.